**The draft Claude Cowork gave me for our manager review skill is fine but doesn't sound like us, and I don't know which parts to double-check. Any tips?**

Two practices address those two problems. For the sound of it, drop an example you like into the working folder, the folder on your machine that Claude reads through the Claude desktop app (for example People/perf-cycle). Claude matches the structure and voice of that example.

For knowing what to check, add this phrase to your prompt:

```
flag anything you're not confident about
```

The flags tell you where to look first when you review the draft. You can use both practices together when asking Claude Cowork to build a /manager-review skill from your framework, rating definitions and template.